Reviewing a colleague's pull request for their Python MCP server, Amara notices an extra parameter on a tool that prints shipping labels. She wonders what value Claude is supposed to pass for it, and whether she may rename it to match the team's style.

The parameter is `ctx: Context` from the MCP Python SDK. It gives the tool a way to send progress updates, the short messages that keep a long call from timing out in Claude Code. Claude doesn't have to supply anything for it, because the SDK fills in the value. The name is free to change, but the type has to stay `Context`.

```python
from mcp.server.mcpserver import Context

@mcp.tool()
async def print_labels(count: int, context: Context) -> str:
    """Print shipping labels."""
    for label in range(1, count + 1):
        await print_label(label)  # the team's own function
        await context.report_progress(label)
    return "All labels are printed."
```